**With `ClaudeSDKClient`, can I stop reading the response once I have the text I want and fire the next `query()`?**

Read it to the end first. In the Python Claude Agent SDK, `receive_response()` returns an async iterator of messages that terminates after a `ResultMessage`. The Claude Cookbook vulnerability detection agent (April 22, 2026, `claude-opus-4-7`) drains that stream fully, through the `ResultMessage`, before issuing another `query()` on the same client, so that the second call sees a clean stream. In this sketch, `client` is an open `ClaudeSDKClient`:

```python
await client.query("Draft a threat model for canary.c")
async for msg in client.receive_response():
    if isinstance(msg, ResultMessage) and msg.is_error:
        raise RuntimeError(msg.result)
await client.query("Refine it with the owner's answers")
```

The loop has no early `break`. It also raises an error when the `ResultMessage` reports one.